The backend of a sports-commentary site talks to Claude through a wrapper that one developer wrote himself. It has grown a retry loop, a timeout hack, a fragile parser for partial output and a function that assembles headers, and typos in field names slip through unnoticed.

Anthropic's official client SDKs for the Claude API already do this work. They manage headers automatically, sending authentication, `anthropic-version` and `content-type`. Requests and responses are handled in a type-safe way. Retry logic and error handling are built in, streaming is supported, and the SDKs take care of request timeouts and connection management.

Adopting an SDK lets him retire those parts of the wrapper. One header stays his job: with a Developer API key scoped to the organization, he passes `anthropic-workspace-id` himself.